**We're planning a Claude Enterprise rollout and our prerequisites are confirmed. What do we decide first?**

Decide how many Claude organizations your company will run: one, or more than one. An organization is the boundary around your members, groups, settings, and data. This question belongs to Structure & Identity, the first of the five decisions in a Claude Enterprise rollout.

It comes first because every other rollout decision sits inside it. With one organization, you make each later decision once. With several, you make those decisions once per organization, since settings in one don't apply in another. Changing the count afterward by merging or splitting organizations requires a full rebuild. After the boundary is set, you choose how members are provisioned into it.